`notifications/cancelled` cancels a task under Model Context Protocol (MCP) proposal SEP-1686 (Tasks, created 2025-10-20). It refers to the JSON-RPC request ID of the task-augmented request. The receiver, which executes the task, SHOULD immediately move it to `cancelled` and cease all associated processing. Because notifications are asynchronous, the halt may not be instantaneous, and receivers SHOULD make a best-effort attempt to stop as quickly as possible. If the task is already `completed`, `failed`, `cancelled` or `unknown`, receivers SHOULD ignore the notification. SEP-1686 is a historical record of the experimental tasks feature in the `2025-11-25` specification.